A new Enterprise Frontier Safeguards (EFS) workspace on Claude Platform has a precondition for each kind of traffic. Real traffic waits until you confirm that the bucket change took effect, because Sealed Safety Data might go to Anthropic-managed storage until then. Test requests wait until Anthropic approves your first user profile. You get that approval by onboarding your first customer or by using one user profile for your whole application.